A bicycle-repair shop offers a chat assistant built in Ruby on the Claude API. One shared client serves every customer, and the developer keeps a side table matching request timestamps to chats so he can work out which trace belongs to which chat.

The Anthropic Ruby SDK's OpenTelemetry tracing lets him attach a conversation ID to each request instead. The ID is passed per request through `request_options`, under `open_telemetry`, with the key `conversation_id`. The shared client can therefore send a different value on each call.

```ruby
message = client.messages.create(
  model: "claude-opus-5-6",
  max_tokens: 1024,
  messages: [{role: "user", content: "Hello, Claude"}],
  request_options: {open_telemetry: {conversation_id: "conv_42"}}
)
```

In this call to `claude-opus-5-6`, `"conv_42"` stands for the shop's own identifier for the chat. `request_options` is an argument of `client.messages.create`, alongside `model`, `max_tokens` and `messages`.